# Annotated Python: selecting keys and matching signature lines for the transparency log

The helpers below cover the key handling in a custom verifier for Anthropic's Access Transparency transparency log, a beta feature read through the Compliance API. They check a newly fetched *checkpoint*, the signed statement that commits to the log's contents.

```python
import base64, hashlib

def fingerprint(public_key_b64):
    return hashlib.sha256(base64.b64decode(public_key_b64)).digest()

def check_new_checkpoint(required, kept_keys, origin_sigs, verify):
    # required: fingerprints; kept_keys: fingerprint -> (key_hash bytes, public key)
    # origin_sigs: decoded bytes of signature lines named for your origin
    if not required:
        raise ValueError("no key is required")
    for fp in required:
        if fp not in kept_keys:
            raise ValueError("required key missing from key set")
        key_hash, public_key = kept_keys[fp]
        lines = [s for s in origin_sigs if s[:4] == key_hash]
        if not any(verify(public_key, s[4:]) for s in lines):
            raise ValueError("signature absent or invalid")
```

`fingerprint` computes SHA-256 over the base64-decoded `public_key` locally. A key enters `kept_keys` only if its algorithm is supported and its fingerprint is in Anthropic's Published key fingerprints table; keep its dates from that table too.

`required` comes from the table, regardless of what the key set holds: every key listed as signing on the fetch date, minus unsupported algorithms and, before February 12, 2027, minus the ML-DSA-65 key. On a planned rotation's switch date, it includes the old or the new ECDSA key, whichever the checkpoint names.

The three `raise` statements match the rejection cases. An empty `required` must fail, since the loop would otherwise pass without checking anything. The first 4 bytes of a line select the key through `key_hash`, and the remainder is the signature; `verify` stands for your own signature routine.

Saved checkpoints take a different path, needing just one valid signature from a key that was signing at save time.